A former anthropic.skilljar.com user who sees no way to import should check two things: whether their Claude account's email has course activity under it, and whether two days have passed, since activity on the old site can take that long to appear. Claude Academy shows its import banner only when such activity exists. With matching emails, no earlier import, and still nothing on Your learning or in Settings after the wait, the learner should contact support through the messenger in the page corner.